After each deploy, Omar notices that the first invoice-extraction request to the Claude API is slower than the ones that follow. The same slow request shows up on a report that runs only once a week. Both jobs use structured outputs, which constrain Claude's reply to a JSON schema sent in `output_config.format`.

The first request with a new schema takes longer because the API has to turn the schema into rules that limit what the model can write. Those rules stay cached for 24 hours after their last use. A changed schema pays the first-request wait again, and so does a rarely used one. That matches both symptoms: Omar's deploys tweak the schema's fields, and the weekly report goes far longer than 24 hours between uses.

The fix for the deploys is to keep the schema stable, changing it only when the output shape really needs to change.